Picture a cached conversation that is refused by a safety classifier, as can happen on some Claude models, and then retried on a different model. Claude Platform can bill that retry as if the new model had handled the conversation from its beginning, which spares you a second payment for the prompt-cache write. This billing treatment is known as fallback credit.